Code execution and file creation works by giving Claude a private, sandboxed computing environment directly in claude.ai. There Claude writes and runs code, for example Python or JavaScript, and relies on common code packages to create documents, spreadsheets and slides. The environment is not restricted to making office files: users can also have Claude analyze data, debug code snippets or create GIFs in it. All Claude plans include the feature.